# How to start a Claude Desktop on 3P deployment from the Standard profile

The Standard security profile is the recommended starting configuration for most enterprise deployments of Claude Desktop on third-party (3P). Follow these steps to build your configuration from it.

**1. Treat the profile as a template.** A security profile is a group of configuration keys offered as an example. Standard is not a preset built into Claude Desktop, so you take its keys and adapt them to your environment.

**2. Set the four Standard keys.**

| Key | Value |
| - | - |
| `deploymentOrganizationUuid` | `<your-org-uuid>` |
| `autoUpdaterEnforcementHours` | `24` |
| `isDesktopExtensionSignatureRequired` | `true` |
| `otlpEndpoint` | `<your-collector>` |

**3. Fill in the two placeholders.** Replace `<your-org-uuid>` with your organization's UUID, and replace `<your-collector>` with your organization's OTLP collector. The remaining two keys come with concrete values, `24` and `true`.

**4. Add your inference-provider keys.** The table holds no keys for an inference provider. You supply the keys for your cloud yourself, and the same step applies if you start from the Restricted or Locked down example instead.

**5. Confirm that the resulting behavior is what you want.** With Standard, two channels to Anthropic remain active: telemetry, which lets Anthropic diagnose issues, and auto-updates, which let Anthropic ship fixes. Users also remain free to extend Claude Desktop by adding their own connectors.

If that last point does not suit you because you work in a regulated environment and must control what users can connect Claude Desktop to, start from the Restricted profile instead.